Once Claude loads an Agent Skill's main file, every token in it competes with conversation history and other context. Extra files behave differently: they sit on the filesystem at no token cost until they are read. An author whose draft has reached, say, 700 lines should therefore move part of it into such files, the pattern known as progressive disclosure. The target, recommended for optimal performance, is a `SKILL.md` body of fewer than 500 lines.